"Consider," "evaluate," and "reason through" are substitutes worth trying when a prompt would otherwise say "think." The swap is recommended for one model under one condition: Claude Opus 4.5 running with thinking turned off. In that configuration Claude Opus 4.5 reacts with particular sensitivity to "think" and to variants of the word, so the alternatives are the wording to test.